**Getting every writable path, and not losing marked entries**

To learn every path a sandboxed command may write, call `writeRootsOf(getFsWriteConfig())`. Do not infer from an empty `denyOnly` that reads are unrestricted, because that no longer holds, and do not reconstruct config objects from `denyOnly` and `allowOnly` alone. Entries marked `"literal": true` travel in `literalDenyOnly`, `literalAllowWithinDeny`, `literalAllowOnly` and `literalDenyWithinAllow`, any of which can be missing when empty. Passing the results of `getFsReadConfig()` and `getFsWriteConfig()` along whole keeps them intact for embedders of Anthropic Sandbox Runtime (srt).

```ts
writeRootsOf(getFsWriteConfig())
```